**To dodge the `fallbacks` restrictions, I plan to catch refusals myself and resend to another Claude model. Will that get around the async tools check?**

No. Moving the fallback into your own code leaves the requirement in place. When a Messages API request has the wait tool, a running result (a call still in progress), or a late result (sent afterward for an earlier async call), the model that your application falls back to must support async tools too.

That matches server-side fallback, where each model listed in `fallbacks` must support async tools or the request returns a 400 error. Before you choose retry targets for these conversations, confirm that each candidate model supports async tools.